**Q: I wrote a handler for `schema_enforcement_failed`, but it almost never fires. How can I force it to check my code?**

Give Claude a schema that nothing can satisfy. Send a short prompt to a model that returns this stop reason (it exists on models later than Claude 5.5), with this raw JSON schema as the structured outputs format:

```json
{
  "type": "object",
  "properties": {
    "next": { "$ref": "#" }
  },
  "required": ["next"],
  "additionalProperties": false
}
```

Every object is required to hold another object, so no JSON can match. Set `max_tokens` to 1,024 or more, because a lower limit can stop the request before the schema failure appears. The parameter is spelled `maxTokens` in the Java and PHP SDKs and `MaxTokens` in the C# and Go SDKs.